Tomás writes software for an equipment rental company. His assistant, built with Claude on Vertex AI, is asked when a generator leased for several hundred days is due back. He checks some answers against a calendar by hand and finds that he cannot always trust them.

The Claude Academy course "Claude with Google Cloud's Vertex AI" names this weakness directly: on its own, Claude does not always handle time-based addition well, especially when the calculation looks many days into the future. Long leases are therefore the cases where Tomás should be most careful. The course's answer is to move the arithmetic out of Claude and into a custom tool, a piece of functionality that the developer builds and Claude calls. Its "add duration to date time" tool handles the math of adding time periods to dates, and a tool like it lets Tomás get due dates from a reliable calculation.